**AI-native maintenance**

AI-native maintenance, Stage 6 of Claude Academy's AI-native SDLC playbook, has a trigger invoke Claude with no person in the path. The trigger can be a control-band breach (a metric leaving its normal range), a ticket, a channel message or a schedule. Claude diagnoses the problem, acts only through gated routes, and writes what it finds as `intent.md`, the planning document that then goes through the playbook's other stages. People triage and review that work and no longer have to start it.